An online bookstore's operations developer, Priya, has been asked to pull audit records for the company's Claude usage. She opens the analytics endpoints she already calls, scans the fields for sessions, active users and spend, and finds nothing resembling an audit trail.

She is looking in the wrong place. On Claude Platform, audit and compliance data comes from the Compliance API, a separate API from the product analytics ones. The Claude Code Analytics API reports Claude Code productivity metrics, and the Claude Enterprise Analytics API reports engagement, adoption and cost.

Priya has two things to plan for. The Compliance API must be set up before she can use it, and it has key types of its own. Her project therefore starts with arranging Compliance API access as its own step, apart from the analytics credentials she already holds.